**Decision guide: keeping the Zoom Video SDK on the client in Next.js**

This guide follows the "Framework Integrations" reference, a collection of official quickstarts and patterns for popular frameworks. It belongs to the video-sdk skill of the Zoom plugin, a partner-built Claude plugin in Anthropic's knowledge-work-plugins repository on GitHub.

**Why is there a decision to make?** The web Video SDK relies on WebAssembly and has to run on the client only, a rule that the reference flags as critical. It marks a bare top-level `import ZoomVideo from '@zoom/videosdk';` as wrong because that causes server-side rendering (SSR) issues. The correct options are the `'use client'` directive or a dynamic import.

**If the project uses the App Router,** the example begins the page with `'use client'` and initializes the SDK inside `useEffect`. The effect's cleanup destroys the client:

```tsx
useEffect(() => {
  const init = async () => {
    const zmClient = ZoomVideo.createClient();
    await zmClient.init('en-US', 'Global', { patchJsMedia: true });
    setClient(zmClient);
  };
  init();

  return () => {
    ZoomVideo.destroyClient();
  };
}, []);
```

**If the project uses the Pages Router,** the example in `pages/video.tsx` loads the whole video component through `next/dynamic` to prevent SSR issues:

```tsx
const VideoComponent = dynamic(() => import('../components/Video'), {
  ssr: false,
});
```

**If the SDK package itself is to be imported dynamically,** the reference gives this form as the alternative to the directive:

```tsx
const ZoomVideo = dynamic(() => import('@zoom/videosdk'), { ssr: false });
```